Four pieces of information define a basic coding agent in Claude Managed Agents: what it is called, which model runs it, its system prompt and its tools. Go expresses them as `Name: "Coding Assistant"`, `Model: anthropic.BetaManagedAgentsModelConfigParams{ID: "claude-opus-5-6"}`, `System: anthropic.String("You are a helpful coding assistant.")` and a `Tools` slice of `anthropic.BetaAgentNewParamsToolUnion`. These fields make up an `anthropic.BetaAgentNewParams` value, which is passed with a context to `client.Beta.Agents.New`. Create the agent once, store its ID, and keep the call out of request handling.